Setting up a podcast-indexing tool, a developer has a list of feed addresses copied from a browser, such as `https://feeds.example.com:8443/shows`, and wants the agent's sandbox to reach those servers and nothing else.

Claude Managed Agents (beta) handles this with `limited` networking on a cloud environment, the configuration for the sandbox where the agent runs. The `allowed_hosts` list names what the sandbox may reach. Each entry is a bare hostname or a wildcard pattern, so the scheme, the port and the path must all be left off. With the Python SDK:

```python
environment = client.beta.environments.create(
    name="podcast-indexer",
    config={
        "type": "cloud",
        "networking": {
            "type": "limited",
            "allowed_hosts": ["feeds.example.com", "*.example.org"],
        },
    },
)
```

Java and PHP spell the field `allowedHosts`; C# and Go spell it `AllowedHosts`. Under `limited` networking, the same list also bounds the `web_search` and `web_fetch` tools.